Credentials can still appear in the logs of a Rust program that uses Anthropic's public beta `anthropic` crate, even though the crate redacts its own output. The exposure comes from other crates, whose log targets lie outside that redaction, and `trace` is the level where it is most likely. Where logs are shared, leave those crates out. One filter that does so turns everything off and then enables the `anthropic` targets at `debug`:

```text
off,anthropic=debug
```